**The Verification Portal is asking what my AWS account is used for. Does the answer matter? I figured I could edit it later.**

Choose carefully now, because a later change might mean going through Anthropic support. The question can come up while you complete verification of a cloud account link in Anthropic's Verification Portal, for either an AWS account or a Google Cloud project. It might not appear every time. If the account or project serves your end customers, pick **Customer use**. For instance, that's the selection for an AWS account sending your customers' requests to Amazon Bedrock with their user profile IDs. The person who started the link is the one who answers it.